A Java developer at a retail analytics company is writing the call that connects a supermarket chain's own bucket to the chain's workspace. He sees two storage fields and wonders whether transcripts should go to a second bucket, or whether he can fill in just one field.

On Claude Platform, this Admin API request turns on Enterprise Frontier Safeguards (EFS) in a linked workspace, which is tied to one customer's user profile. In it, `transcripts_storage` is set to the same bucket as `safeguards_storage`. The names vary by SDK:

| Field | Java, PHP | C#, Go |
|---|---|---|
| `transcripts_storage` | `transcriptsStorage` | `TranscriptsStorage` |
| `safeguards_storage` | `safeguardsStorage` | `SafeguardsStorage` |

He points both `transcriptsStorage` and `safeguardsStorage` at the chain's one bucket. That same request also turns off Anthropic Human Review, and it needs a credential that can attach storage.